Uploading a file through the Files API creates data that a Claude Platform feature keeps for its own use. The same is true of a code execution container, the results of a Batch API job and a Claude Managed Agents session. Using such a feature inside a Messages API request doesn't bring its stored data under Zero Data Retention coverage from Enterprise Frontier Safeguards (EFS), the beta offering that otherwise applies to Messages API requests in an EFS workspace.